**Monthly code execution allowance per organization**

The monthly allowance for the Claude API code execution tool is 1,550 free hours, granted to each organization. Once usage passes 1,550 hours, further time is billed at $0.05 USD per hour, per container. These figures belong to execution time billing, which applies when a request includes neither `web_search_20260209` nor `web_fetch_20260209` (or later versions); requests with those tools carry no additional code execution charge.